**Q: One of our platform's customers no longer wants Enterprise Frontier Safeguards. How do we turn it off for them?**

On Claude Platform, ending Enterprise Frontier Safeguards (EFS) for a customer has two parts. First, move the customer's traffic off EFS. Second, remove the eligibility mark from their user profile; in the Claude Console, this mark is the **EFS eligible** setting.

There is one exception to the second part. If you will serve that customer with zero data retention (ZDR), leave the mark in place and only move the traffic.

Deleting the customer's user profile is another way the mark goes away, since a delete removes it too.